The `ant` CLI reaches a new Kubernetes install of self-hosted Claude Managed Agents through a forwarded port and two variables:

```bash
# first terminal
kubectl -n cma-server port-forward --address 127.0.0.1 svc/cma-server 8400:8400
# second terminal
export ANTHROPIC_BASE_URL=http://127.0.0.1:8400
export ANTHROPIC_API_KEY=$(kubectl -n cma-server get secret cma-server-keys -o jsonpath='{.data.CMA_SERVER__API_KEY}' | base64 -d)
```

Write `127.0.0.1`, not `localhost`. Should the forward fail because another program holds the port, free it and rerun the command first, as that program could read your keys. A server values file with `earlierNames: true` uses different names.